Daniel lowered his transcript retention to ten days in his personal Claude Code settings file. A month later, the transcripts from his terminal work are gone, but those from sessions he ran in Claude Desktop and in Cowork remain, and he suspects his setting was ignored.

This is the default behavior. The `cleanupPeriodDays` setting controls how many days Claude Code keeps session transcripts, yet transcripts of sessions started or last continued in Claude Desktop or Cowork are kept past that period. This holds whatever value is set for the key outside managed settings, so editing user, project or local files doesn't change it. The period does still apply to these transcripts in some cases, such as under the HIPAA configuration. For sessions in Claude Desktop's Code tab, Daniel can set an age limit with the separate key `desktopSessionCleanupPeriodDays`.